A bike-share operator's rebalancing planner asks the company's own server for dock counts while it works through every station. A dispatcher halts it, types "skip the north district," and gets a rejection instead of a reply.

The planner is a Claude Managed Agents (beta) session with a dynamic workflow run, and the dock lookup is a custom tool that the client executes. A `user.interrupt` does not necessarily clear those lookups: a run thread's tool call might still be waiting on the client. While the session is `idle` with `requires_action`, a `user.message` returns 400.

The order of operations fixes it. After the interrupt, the client answers every waiting call, either with a real result or by cancelling it, and only then sends the dispatcher's `user.message`. One exception applies: with async tools, the message is usually accepted in that state.